Arjun supports a trade association that hands out entry URLs for its online events. He wants to generate them, review them, change them and retire old ones from an internal admin page, and he needs the permission name for each action.

Zoom Events calls these event access links. The Zoom plugin for Claude (anthropics/knowledge-work-plugins, file `skills/oauth/references/granular-scopes.md`) lists five granular OAuth scopes, the per-endpoint permission strings, in its Event Access table. Listing event access links uses `zoom_events:read:list_access_links`, and getting a single link uses `zoom_events:read:access_links`. Creating a link uses `zoom_events:write:access_links`, updating event access uses `zoom_events:update:access_links`, and deleting a link uses `zoom_events:delete:access_links`.

Each scope has an `:admin` variant, for example `zoom_events:delete:access_links:admin`. The two read scopes differ only by the `list_` prefix, so Arjun's list view and his detail view rely on different strings.